Workload authorization grants (WAG), a by-request beta of Claude Managed Agents on the Claude API, need their credential set up only once. After that, Anthropic obtains an access token whenever an agent needs one. When a session calls the MCP server, Anthropic signs a grant, which is a short-lived JSON Web Token (JWT) identifying the agent and your organization. Anthropic sends the grant to the MCP server's authorization server, gets an access token in return, and uses that token to call the MCP server.